Claude Code can publish a session's output as a private web page on claude.ai through its Artifact tool. There are three ways to stop that. In a settings file, `enableArtifact` set to `false` turns the tool off:

```json
{
  "enableArtifact": false
}
```

The deprecated `disableArtifact` key has the same result. The third way is the environment variable `CLAUDE_CODE_DISABLE_ARTIFACT` with the value `1`, which suits anyone who needs the tool to stay off, since once the variable is set a settings file cannot re-enable it.